**Q: I want the actual files of a particular plugin version, not just a record about it. Can the Claude API hand those over, and does the download show up anywhere?**

It can. Download Plugin Version Archive, part of the Claude API's beta Organization endpoints, downloads one version's `.zip` archive exactly as stored:

```
GET /v1/organizations/plugins/{plugin_id}/versions/{version}/content
```

The path is the one for a single Plugin version with `/content` added at the end. As for visibility, downloads of Plugins from members' personal plugin marketplaces can be recorded on the Compliance API activity feed. Anthropic's documentation makes that statement specifically about Plugins in personal marketplaces, and says the downloads "can be recorded" there.